Chen's photo-cataloguing server, built on the Model Context Protocol (MCP), crashes when a user unplugs an external disk, and it asks every client for folders even when the client cannot supply them.

The server uses MCP Roots, the directories and files a client exposes as relevant. Servers that use roots SHOULD check for the client's `roots` capability before usage, which addresses the second problem, and SHOULD handle cases where roots become unavailable, which addresses the first. Three more recommendations apply: respect root boundaries during operations, validate all paths against the provided roots, and cache root information appropriately. The protocol does not enforce those boundaries, so staying within them is up to Chen's code. Because Roots is deprecated as of protocol version `2026-07-28`, he SHOULD also migrate to tool parameters, resource URIs, or server configuration.